The cluster at a cheese distributor has no route to `api.anthropic.com`, so its engineer must produce the signing certificate by hand before claude.ai can reach the private catalog server.

This fits the "Your own CA" option of a Claude Enterprise MCP tunnel, meant for deployments that can't have a setup token or access to that host. You create a certificate authority (CA) for this tunnel only. With OpenSSL 3, in bash or zsh, run this in a new, empty directory:

```bash
(umask 077; openssl req -x509 -newkey ec -pkeyopt ec_paramgen_curve:secp384r1 \
  -pkeyopt ec_param_enc:named_curve -nodes -sha384 -days 1825 -keyout ca.key -out ca.crt \
  -config <(printf '%s\n' '[req]' prompt=no distinguished_name=dn x509_extensions=ca \
    '[dn]' 'CN=MCP Tunnel CA' '[ca]' basicConstraints=critical,CA:TRUE,pathlen:0 \
    keyUsage=critical,keyCertSign,cRLSign subjectKeyIdentifier=hash))
```

Two files result: the key `ca.key` and the certificate `ca.crt`. Next, add the CA to the tunnel with an Owner. Never substitute the company CA, because anyone who can read the namespace's Secrets can read the key.